Extra material does not make up for a missing essential in the end-to-end evaluation of the Claude Cookbook guide "Retrieval augmented generation" (July 2, 2024). One response listed F1 score, consistency, structure and bias/fairness alongside accuracy and speed, but it did not treat cost as a core metric, giving it only a passing mention. Because the reference required all three of accuracy, cost and speed, the verdict was `<is_correct>false</is_correct>`. That ruling came from the judge model, which was Claude 3.5 Sonnet in the recorded run.